**Could a Claude Code session get to our cluster's control plane through the self-hosted Agent Proxy?**

It's possible, because the self-hosted Agent Proxy (beta) connects to private address ranges. Block new connections from the proxy to ranges that sessions have no use for, such as:

* a cluster's control plane
* admin and production networks
* your runners' network
* your cloud or platform's metadata address if it isn't link-local, unless the proxy's cloud identity needs it

While adding these rules, keep the proxy's outbound paths and its cloud credentials endpoint reachable. Also review the broad domains in your Claude Tag bundles, which decide the hosts that sessions can reach.